# Maintenance audit: do old server tool versions need upgrading?

An engineer inherits a Claude API service that answers product questions. It declares three server tools, meaning tools that run on Anthropic's infrastructure: `web_search_20250305`, `web_fetch_20250910` and `code_execution_20250825`. Newer dates exist for each one.

**Is anything broken?** No. Anthropic issues a new `_YYYYMMDD` version when a tool's behavior, schema or model support changes, and the earlier versions stay available. The three types need no beta header, and neither do their newer versions listed below.

**What would an upgrade add?**

| Newer type | Capability added |
| --- | --- |
| `web_search_20260209`, `web_fetch_20260209` | Dynamic content filtering |
| `web_fetch_20260309` | A cache-bypass option |
| `web_search_20260318`, `web_fetch_20260318` | Response-inclusion control |
| `code_execution_20260120` | Programmatic tool calling from within the sandbox |
| `code_execution_20260521` | The per-cell time limit, disclosed in the tool description |

These versions are capability-keyed: old and new are both current, and the need for the feature decides.

**Findings.** The service wants programmatic tool calling, so code execution moves to `code_execution_20260120`. Nobody has asked for filtering, cache bypass or response-inclusion control, so the web tools stay as they are. The engineer also finds the legacy `code_execution_20250522` in a test script. That version supports only Python, and Bash and file operations begin with `code_execution_20250825`, so the script is updated.

**Before release.** Model support varies by tool and by tool version. The engineer adds a startup check that uses the Models API to see whether the configured model accepts web search and code execution.